One request asks for everything: a mobile app agency tells its agent to generate all the screens of a booking app and save them. The turn ends with `tool_use_limit_reached_error`, which puzzles the developer, since the agent made only a handful of tool calls.

The error's message explains it. In self-hosted Claude Managed Agents, this error has two causes. One is 500 consecutive tool-calling replies with no answer from a worker or client. The other is identified by a message that starts like this:

```text
This turn stopped because 5 model responses
```

That wording means the replies ran out of room during a tool call. The remedy is to ask for the work in smaller pieces. A `user.message` continues the session, so the agency can send one that requests only the login screen and then ask for the remaining screens one after another.